Forty new hires start at a design studio on Monday, and Amara in people operations has two questions for IT. Will the company directory groups decide which kind of Claude seat each person gets, and will newcomers receive a greeting message once they are added?

IT can answer both from the Claude Compliance API with `GET /v1/compliance/organizations/{organization_id}/settings`. The boolean `sso_seat_tier_assignment_enabled` reports whether members get their seat tier from their identity provider (IdP) groups, and it matches the admin setting "Assign seat tiers to IdP groups". The boolean `scim_welcome_email_enabled` reports whether members get a welcome email when directory sync (SCIM) adds them, and it matches "Send a welcome email to new members".

If the second value is false, Amara knows to mention Claude in her own onboarding message. Both values show the state currently in force after all policies are applied.